# Reacting after a session's model has changed (TypeScript Agent SDK)

Code that should run after a session has moved to another model needs the old and new names (`from_model`, `to_model`) and the origin of the change. In the TypeScript Agent SDK that origin, `source`, has five possible values: `"command"`, `"picker"`, `"sdk"`, `"auto"` and `"resume"`. The last two are absent from `PreModelSwitchHookInput`, whose fields are otherwise the same: `requested_model` (string or null), `context_tokens`, `prompt_cache_warm`, `cache_ttl` (`"5m"` or `"1h"`), `estimated_cache_write_usd` and `pricing` (`"configured"`, `"catalog"` or `"default"`). The hook for this job is `PostModelSwitch`, with input typed `PostModelSwitchHookInput`.

```typescript
function describeSwitch(input: PostModelSwitchHookInput): string {
  return `${input.from_model} -> ${input.to_model} (${input.source})`;
}
```